The releases channel shows nothing for the afternoon, so an incident commander is ready to conclude that her team changed nothing before payments began failing. The fictional card-declines triage reference in Anthropic's `anthropics/oncall-kit` repository warns against that conclusion. Its third check, Timeline, compares the onset of declines with two things: the `deploys` window, posted in `#releases`, and any risk-rule changes. The example notes that at its made-up web shop, "risk-rule pushes don't post to #releases," so the rules changelog has to be checked explicitly. An empty releases channel therefore does not rule out a rule change. Applying the same check, she would note when declines started, compare that time with the deploy window, and then open the rules changelog separately to look for a change in the same period.